`web_search` appears in Claude Managed Agents as an entry of the agent toolset, where web search is on by default. That entry takes the domain filter, either `allowed_domains` to include results only from listed domains or `blocked_domains` to exclude listed domains. It also accepts `user_location` for localizing results. Web search in Managed Agents comes without `max_uses`, `citations` or `cache_control`.